An online bookstore's `catalog` namespace holds several workloads, but only the blurb writer should call Claude. The developer wants a way to admit that one workload on the self-managed Kubernetes cluster and keep its neighbours out.

Workload Identity Federation (WIF) handles this through the federation rule, which states which pod tokens can be exchanged for an Anthropic access token. A pod token's `sub` claim names both its namespace and its service account. Pinning both means giving `subject_prefix` the full `system:serviceaccount:<namespace>:<name>` value with no trailing `*`:

```json
"match": {
  "subject_prefix": "system:serviceaccount:catalog:blurb-writer",
  "audience": "https://api.anthropic.com"
}
```

The trailing `*` is what turns the value into a prefix match. Loosening it to `system:serviceaccount:catalog:*` is appropriate only if every service account in the namespace should map to the same Anthropic service account, which is not the case for this store.